Knowing what a team has been doing is one question, and knowing how that work connects to pipeline (the sales opportunities in progress) is another. A plugin in the Claude marketplace says that it addresses both, by reporting on team activity and linking the activity to pipeline. That plugin is the Common Room connector, listed with the tagline "Your GTM Copilot".